**Q: I used Dispatch to kick off Claude Cowork tasks when I was away from my desk. I'm guessing that now it's retired, I have to be sitting at the desktop app to start anything. Is that right?**

No. Anthropic's changelog entry of December 11, 2026, the one that retired Dispatch, explains that Claude Cowork can now run in the cloud. Because of that, you can start tasks and check on them from the web, from desktop, or from mobile, and none of that requires Dispatch. The desktop remains one of the three places you can work from, alongside the web and your phone.